Three results can close a claim chart, and every one hands the matter to an attorney. If the product practices each element of a claim as written, attorney review must come before proceeding. Where some elements are not clearly present, an attorney assesses literal infringement and the doctrine of equivalents. When claim construction, meaning how a term is read, decides an element, attorney construction is needed before proceeding. "No infringement" is never an available conclusion under `fto-triage`, the freedom-to-operate triage skill in the ip-legal plugin of Anthropic's claude-for-legal repository.